Tracking how a Claude Enterprise member's spend moves over two weeks calls for daily figures. The Python SDK code below prints member, day and cost from the Usage and Cost Analytics API.

```python
client = anthropic.Anthropic()

cost_rows = client.beta.organization.analytics.cost.list(
    starting_at="2026-06-09T00:00:00Z",
    ending_at="2026-06-23T00:00:00Z",
    time_bucket_width="1d",
    actor_types=["user_actor"],
    group_by=["actor"],
    limit=1000,
)

for cost_row in cost_rows:
    actor = cost_row.group.actor
    if actor is not None and actor.type == "user_actor":
        print(f"{actor.user_id} {cost_row.starting_at}: {cost_row.cost.amount}")
```

Expect a row per member for each day with usage, and read every page so that no member's series is cut short. The daily split comes from `time_bucket_width="1d"`.